**Are response headers lost once the SDK throws?**

*I figured an exception in the Anthropic Java SDK only gives me a message, so I'd have to drop to my own HTTP client to see headers on an error.*

The headers travel with the exception. Every exception that represents an error response from the API extends `AnthropicServiceException`. Catch that class and call `headers()` on it:

```java
try {
    Message message = client.messages().create(params);
} catch (AnthropicServiceException e) {
    var retryAfter = e.headers().values("retry-after");
    System.out.println(retryAfter);
}
```

Note the return type: `values("retry-after")` gives you that header's values as a list, not a single string. This class applies to error responses. The broader `AnthropicException` family also covers other causes of a failed request, such as a connection failure.